**Smallest sensible body for opening a session in Claude Managed Agents over HTTP? How many fields?**

The minimal cURL example uses three: `agent`, `environment_id` and `async_tools`. They are posted to `https://api.anthropic.com/v1/sessions` with the beta header:

```bash
curl -X POST https://api.anthropic.com/v1/sessions \
  -H "Content-Type: application/json" \
  -H "x-api-key: $ANTHROPIC_API_KEY" \
  -H "anthropic-version: 2026-10-21" \
  -H "anthropic-beta: managed-agents-2026-04-01" \
  -d '{
    "agent": { "type": "agent", "id": "agent_abc123", "version": 1 },
    "environment_id": "env_abc123",
    "async_tools": { "type": "enabled" }
  }'
# -> { "id": "sesn_abc123", ... }
```

Here `agent` points to an agent that was created earlier with `POST /v1/agents`, `environment_id` names the environment (a value like `env_abc123`), and `async_tools` is set to `{"type": "enabled"}`. The `id` in the response is the new session's ID, which looks like `sesn_abc123`.